**One type hint for four kinds of tool server**

A platform engineer at a logistics firm is writing a loader that builds tool server settings for several teams. Some servers start from a local command, some live at a web address, and one runs inside the application. She has been annotating all of them as `dict` and wants a more precise hint.

In the Python Agent SDK, `McpServerConfig` is the union type that covers MCP server configurations:

```python
McpServerConfig = (
    McpStdioServerConfig | McpSSEServerConfig | McpHttpServerConfig | McpSdkServerConfig
)
```

`McpStdioServerConfig` describes a server by its `command`. `McpSSEServerConfig` and `McpHttpServerConfig` each describe one by its `url`. `McpSdkServerConfig` describes an in-process server through its `instance`. Her loader can declare `McpServerConfig` as the type of each entry. The `claudeai-proxy` variant seen in status reports is output-only and isn't part of this union.